Flexpa, a health records connector in the Claude marketplace, lets users ask about their clinical history. Its listing defines that category as the user's conditions, medications and prescriptions, allergies, immunizations, procedures, visits, care plans and care team. Questions about any of these can be put to Claude in plain language after the user has authorized Flexpa to retrieve the record.